**Rating Operational Risk by Likelihood and Impact: The risk-assessment Skill**

Anthropic's GitHub repository anthropics/knowledge-work-plugins contains an Operations plugin, a business operations plugin designed primarily for Cowork, Anthropic's agentic desktop application, that also works in Claude Code. One of its components is the risk-assessment skill, defined in the file `operations/skills/risk-assessment/SKILL.md`. The skill's stated purpose is to "systematically identify, assess, and plan mitigations for operational risks."

Identification is organized around six risk categories: Operational, Financial, Compliance, Strategic, Reputational and Security. Assessment relies on a risk assessment matrix, a three-by-three grid that crosses two ratings. Likelihood is rated High, Medium or Low, and impact is rated Low, Medium or High. The cell where the two ratings meet gives the risk level, which takes one of four values: Critical, High, Medium or Low.

| | Low Impact | Medium Impact | High Impact |
|---|---|---|---|
| **High Likelihood** | Medium | High | Critical |
| **Medium Likelihood** | Low | Medium | High |
| **Low Likelihood** | Low | Low | Medium |

Read row by row, a high-likelihood risk rises from Medium to High to Critical as its impact grows. A medium-likelihood risk moves from Low to Medium to High across the same columns. A low-likelihood risk stays Low at both low and medium impact and reaches Medium only at high impact.

Of the nine cells, exactly one is Critical, the one where high likelihood meets high impact. Two cells are High, three are Medium and three are Low. The grid treats the two dimensions symmetrically: high likelihood with low impact and low likelihood with high impact both come out Medium, while high likelihood with medium impact and medium likelihood with high impact both come out High.